**Q: I've been reading through the skills in the TouchDesigner plugin for Claude, and my impression is that td-general is supposed to come before the others. Have I got that right?**

You have. The description of td-general in the TouchDesigner plugin says: "Load FIRST on any TouchDesigner task, before any other td- skill." The instruction applies to every TouchDesigner task, so td-general precedes more specialized skills such as td-build-planning or td-dat-family. It covers core TouchDesigner conventions and the skill map. The topics its description names are workflow phases, naming, paths, tool preferences and universal pitfalls.